**Need a working Python snippet where a tool I name is guaranteed to get called.**

Set `tool_choice` to type `tool` and give the tool's `name`. This Claude API request forces `get_weather` on Claude Opus 5:

```python
client = anthropic.Anthropic()

tools = [
    {
        "name": "get_weather",
        "description": "Get the current weather in a given location",
        "input_schema": {
            "type": "object",
            "properties": {"location": {"type": "string"}},
            "required": ["location"],
        },
    }
]

response = client.messages.create(
    model="claude-opus-5",
    max_tokens=1024,
    tools=tools,
    tool_choice={"type": "tool", "name": "get_weather"},
    messages=[{"role": "user", "content": "What's the weather like in San Francisco?"}],
)
```

Check the model before swapping it. Claude Fable 5.2 and 5.1, Claude Mythos 5.2 and 5.1, Claude Opus 5.6 and 5.5, and Claude Sonnet 5.6 and 5.5 return a 400 error for this `tool_choice`. On models that accept it, manual extended thinking (`thinking: {type: "enabled"}`) causes an error.